A large share of people who would like to handle their money well lack the time, aptitude, or interest to work through an app's dashboards. Rocket Money already served millions of users, but the benefit came only when those users did the work. Chase Adams, the company's VP of AI Engineering, wanted no one to have to read a graph or open a dashboard, and Aaron Dignan, VP of Product & AI, described the aim as a financial expert in everyone's pocket. The result was Rowan, a financial agent built on Claude and reached by text message.